A Claude Enterprise seat gives a Claude Code user a pool of usage included in the organization's plan, reset on a rolling window. When that user reaches the limit, the message states when the window resets. Two options exist in the meantime. The user can run `/model` to switch to a lighter model, or can temporarily fall back to an API key, but only if the organization allows it. API key usage is billed per token.